Before following steps for importing or exporting Claude memory, check which labels your Settings display. Finding **Generate memory from chat history** in the updated Settings layout, or finding **Memory** under **Settings > Capabilities**, means you have the legacy memory experience. A **Memory from chats** setting in **Settings > Your Claude** (updated layout), or a **Settings > Memory** page, means you have the new memory experience, Claude's improved version of memory from chats.